One wrong value broke sign-in for a brewery's batch-scheduling tool. The developer fixed it an hour ago, yet members who sign in from Claude still hit the old behavior.

The tool's MCP server connects through an MCP tunnel in Claude Enterprise, and the corrected value is `resource` in its OAuth metadata. With a Tunnel OAuth configuration or with split metadata, Claude saves the metadata of the MCP server and of the authorization server together. How long the saved copy lasts depends on the two reads:

- **Both reads succeed:** at sign-in, Claude reads both documents again if the saved copy is more than 5 minutes old.
- **Either read fails:** Claude can keep using the saved copy for up to 24 hours.

In the second case, a correction to either document has to wait, and the saved copy can't be cleared to shorten the delay.